`The system cannot find the path specified.` and `File Not Found` mean the same thing when a Command Prompt user looks for the Claude Code executable on Windows: the native installer has not placed a program under the user profile, although an npm or WinGet copy could still exist. The opposite outcome is a directory listing that shows `claude.exe`, which moves the troubleshooting on to PATH, the folders that CMD searches for programs. The command that gives these answers is:

```batch
dir "%USERPROFILE%\.local\bin\claude.exe"
```